A study physician sees serious liver damage in a participant and notices that the drug's safety documents already mention liver trouble. He asks whether that mention makes the event an expected one. The clinical trial protocol template in the clinical-trial-protocol skill of Anthropic's anthropics/healthcare repository uses nearly this case to illustrate "unexpected" adverse events. Hepatic necrosis would be unexpected, by virtue of greater severity, if the Investigator's Brochure (IB) or package insert referred only to elevated hepatic enzymes or hepatitis.

A second example turns on specificity instead. Cerebral thromboembolism and cerebral vasculitis would be unexpected, by virtue of greater specificity, if the IB or package insert listed only cerebral vascular accidents. Both follow from the template's definition, under which an event not listed at the observed specificity or severity is unexpected. The physician compares the exact listing with the exact event, not just the organ involved.